# How to set up a Python client and tool list for Claude's async tools

Async tools let an application run a slow tool in the background while its loop keeps calling the Claude Messages API. They require a model that supports them. These steps cover the setup that precedes the loop in Anthropic's example program.

**Step 1: Meet the prerequisites.** Install the latest version of the SDK and provide a credential that the SDK can find. When you work on your own computer, signing in with the CLI gives you one. If you build the C# version of the program instead, you also need .NET 9 or later.

**Step 2: Create a client that retries more.** Without configuration, the SDK retries a failed request 2 times. Raise the count to 10, so that a brief overload of the API doesn't end the loop while background work is in progress:

```python
import anthropic

client = anthropic.Anthropic(max_retries=10)
```

**Step 3: Declare your own tools the ordinary way.** Give each one a `name`, a `description` and an `input_schema`. The example's `run_tests`, which runs in the background, and its `list_packages`, which gets an immediate answer, both use only these three fields. You add no async field to the slow one.

**Step 4: Put the wait tool at the end of the same list.** Its type is `wait_20261101`, its name is `wait`, and it takes `max_wait_seconds`. The example keeps that value, 600, in a constant. This shortened list shows the quick tool followed by the wait tool:

```python
MAX_WAIT_SECONDS = 600

tools = [
    {
        "name": "list_packages",
        "description": "List the packages in the repository.",
        "input_schema": {"type": "object", "properties": {}},
    },
    {"type": "wait_20261101", "name": "wait", "max_wait_seconds": MAX_WAIT_SECONDS},
]
```

The definition of `run_tests` belongs in that list too, ahead of the wait tool.